**So every number in the Claude for Manufacturing bid comparison can be traced to a specific document, not just a general note about the quotes?**

Yes. The `supplier-quote-request` skill puts a Source column on every comparison table, and the column is not optional. It names each bid's file and page, sheet or email. The skill's example of an acceptable entry is `bid_example-finishing_2026-10-22.txt`, while a loose reference such as "the bid files" is ruled out. The stated reason is that "a figure a buyer cannot trace back is one they will re-key". Traceability starts at ingestion in step 11, where every value in a bid record is stored with its `source_ref`.